Grace manages infrastructure at a media company. Her alerting server receives messages when an external key fails, yet never when it recovers, and she wonders what that URL is actually set to receive.

The Claude API shows this in the beta call `GET /v1/organizations/webhooks`, which requires the header `anthropic-beta: webhooks-2026-10-07`. Each organization webhook endpoint in the response carries `enabled_events`, an array of the event types delivered to that endpoint. Seven types exist in total, among them `external_key.failed`, `external_key.recovered` and `external_storage.failed`. In Grace's case the field might look like this:

```json
"enabled_events": [
  "external_key.failed"
]
```

Since `external_key.recovered` is not in the array, that type is not delivered to the endpoint. Any code that she writes around this field should expect more values than the three named here.